**Renewals that can quietly end an application**

Nine years is the term of an 8(a) certification, HUBZone status has to be recertified, and funders check the date on the most recent audit. Three other items come due every year: insurance certificates, charity registrations in each state, and SAM.gov registration, which commonly lapses. Left unwatched, any of these can disqualify a grant or bid submission without warning. This list is how the grant-rfp-writer skill, in Anthropic's Small Business plugin, describes keeping its organization profile current.